# Questions and Answers: Who Should Poll a Long-Running MCP Tool?

These answers draw on SEP-1686, the Model Context Protocol (MCP) Tasks proposal created on 2025-10-20. It is preserved as a historical record of the experimental tasks feature in the `2025-11-25` specification, and the draft specification carries tasks in the `io.modelcontextprotocol/tasks` extension (SEP-2663). A task wraps a request so that the requestor can poll its state and fetch its result later.

**Can the agent simply poll a status tool?**
It can try, but the proposal reported unreliable results. A deep research tool was divided into a `create` tool for starting a report job and a `get` tool for its status or result. At times the agent made one `get` call, claimed to be "waiting", and closed its turn. Nothing further happened until the user sent another message. The proposal did not name the model.

**Why does a stalled agent matter to the server?**
Expiration becomes hard to plan. When the agent stalls, there is no predicting the moment at which the client will retrieve the result.

**Does a `wait` tool fix it?**
A `wait` tool for the model is a possible workaround, and it trades one problem for another: the model is prevented from doing any other work concurrently.

**What did SEP-1686 want instead?**
In its code migration case, the stated ideal was native polling of tool state at the data layer. A tool could then run in the background with the rest of the chat session unblocked, while polling and result retrieval stayed deterministic. The proposal said it directly supported this as one solution shared by many tools.

**Who tells the model that a result is ready?**
The host application does. SEP-1686 left notifying the model outside its support for the deep research case.